Meridian Connector for Xero, a plugin in the Claude marketplace, is set up client by client. A firm connects the clients it authorizes, chooses read-only or read-write ledger access for each one, and works from the AI tool its team uses. Afterward the team reviews the results, along with any items that need its judgment.